**Which settings-file variable changes need a Claude Code restart**

You delete a variable from `settings.json` and Claude Code still has it set, or you edit an OpenTelemetry variable and monitoring doesn't change. Both outcomes are expected until `claude` is relaunched. Removals never unset a variable in a session that is already running, and startup-only features such as OpenTelemetry monitoring stick with what they read at launch. Apart from those cases, adding or changing an entry under the `env` key reaches the running session's environment when the file is saved.